**Q: Walk me through the minimum sequence for onboarding a Slack channel via the Claude Tag API. Where do the IDs come from?**

It takes two steps in this beta API, which is available to Claude Enterprise organizations only.

1. List your connected Slack workspaces and copy `slack.workspace_id` from the response. That value is Slack's own ID for the workspace.
2. Create the channel by sending that workspace ID, the Slack channel ID, and any settings, such as instructions. The channel ID comes from the channel's details in Slack.

After step two, the channel has an ID in the Claude Tag API and its settings are stored. Setup does not add Claude to the channel in Slack. If the channel was already set up, the request replaces the settings you send and keeps the others.